**HTTP 403 in Claude Code's artifact fetch error**

```text
artifact content fetch failed (proxy refused the connection: HTTP 403)
```

Claude Code shows this when the proxy set in `HTTPS_PROXY` or a related variable refuses to tunnel to `*.frame.claudeusercontent.com`, the host that serves artifact content. The 403 is the proxy's own reply, so the artifact host isn't the one denying access. Ask whoever runs the proxy to allow that host.